Projected monthly AWS costs with a return-on-investment (ROI) analysis, and an implementation timeline with a risk register, are the last two outputs of one Claude marketplace workflow for leaving Google Cloud Platform for Amazon Web Services. The cost projection comes from the fourth phase, Estimate, and the timeline from the fifth, Execute. Both phases are part of the Migration to AWS plugin (migration-to-aws).